A team can build on a fast, cost-effective Claude model first and move up only when testing reveals something that model cannot do well enough. On Claude Platform this is called starting efficiency-first, and the initial model is Claude Haiku 5.5. After implementing with it, the team tests its use case in depth and checks the results against its requirements. An upgrade follows only when needed to close a specific capability gap.